Elena administers Claude Code for an engineering department and is building a dashboard that mirrors the choices developers see when asked for approval. Her copy keeps disagreeing with the real dialogs.

She built it from `permission_suggestions`, the optional array of suggested permission updates in a `PermissionRequest` hook's input. That array isn't an exact list of the options shown, because each permission dialog builds its own. Some dialogs, such as the one for file edits, don't read the array at all and derive their options from the request itself. A dialog that reads it can still withhold an option whose suggestion stays in the array, for example when `allowManagedPermissionRulesOnly` hides rule-saving options. It can also offer options with no entry, such as **Yes, and switch to auto mode**, which changes the permission mode directly. Elena should label the data as suggestions.